**Q: We've been deleting Zoom Mail messages one request at a time. Can the API handle several emails together?**

It can. The Zoom Mail API has two batch operations for messages, and the Mail reference in the partner-built Zoom plugin for Claude (in Anthropic's knowledge-work-plugins repository) lists both under the Messages tag:

```
POST /emails/mailboxes/{email}/messages/batchDelete
POST /emails/mailboxes/{email}/messages/batchModify
```

`batchDelete` has the operation ID `batch_delete_emails` and batch deletes the specified emails. `batchModify` has the operation ID `batch_modify_emails` and batch modifies them. Both use POST, including the delete, whereas deleting a single email uses the DELETE method on `/emails/mailboxes/{email}/messages/{messageId}`.